An appliance maker's help bot runs its own search over product manuals, pastes the hits into the prompt, and asks Claude to write "[1]" or "[2]" after each claim. The numbering drifts, and matching markers to manuals takes extra parsing code.

Search results on Claude Platform are content blocks built for this. Each block holds one of the developer's own search results together with a source and a title. Claude can cite these blocks the same way it cites web search results.

The retrieval stays with the appliance maker. What changes is the packaging: the bot sends each manual passage it finds as a search result content block, with the source identifying where the passage came from and the title naming the manual.